# Questions and answers: rolling out EFS buckets across workspaces

These answers concern customer-owned storage for Enterprise Frontier Safeguards (EFS, in beta), in which a workspace's Sealed Safety Data is kept in a bucket in your own cloud account.

**How do I see which buckets my organization has registered?**
Call `GET /v1/organizations/external_storage` in the Admin API. It returns External Storage records, Anthropic's records of your buckets, newest first. A page holds 20 unless you pass `?limit=`, which allows up to 1,000. For more results, send `next_page` from the response as `?page=`.

**Which status tells me that a bucket is activated but unused?**
Look for a `status.type` of `available`, shown as Ready under **Storage destinations** in the Claude Console. A bucket still awaiting activation is `pending_configuration` (Needs setup), and one that at least one workspace is set to use is `active` (Active). Once its former workspaces have all left, it is `draining` (Draining), and you keep both the bucket and Anthropic's access.

**My test request got a 503 error with `storage_not_ready`. What now?**
On Claude Platform, retry the Messages API request in a minute. Test requests there use a credential for the workspace being tested.

**I added a second workspace to a bucket that already receives data. Are new objects enough?**
No. They don't show that the second workspace's change took effect, so ask your Anthropic account team before sending it real traffic.

**What does Anthropic retain while a Legacy Zero Data Retention (ZDR) workspace switches over?**
For an existing Legacy ZDR workspace on Claude Platform that gets its first bucket, Anthropic retains no more than it would on Legacy ZDR until the change takes effect.